**Q: Prompt tuning has plateaued on our Claude support agent and the conversations keep getting more complicated. What else is on the menu?**

In complex scenarios, several common strategies go beyond standard prompt engineering techniques and guardrail implementation strategies. Match each to its symptom:

- **Long context latency:** adopt Retrieval Augmented Generation (RAG), which retrieves only information relevant to the query instead of putting all context in every prompt.
- **Questions that need real-time data:** add tool use, so that Claude can work with live information such as account balances or order details.
- **Misuse, out-of-scope queries or inappropriate responses:** strengthen input and output guardrails, for example with input validation, citations, a competitor mention filter and removal of personally identifiable information.

Work out which of these problems your chatbot shows, then apply the matching strategy.